**A second `Failed to fetch` names a package that Claude Desktop needs**

Read the package name in the error when `apt` reports `Failed to fetch` even after recommended packages are skipped. The named package is one that Claude Desktop can't do without, so it has to be on the device before the app is installed. This situation arises during an offline install of Claude Desktop on third-party (3P) on Ubuntu, with the command `sudo apt install --no-install-recommends ./claude-desktop-offline.deb`.